After an afternoon spent mapping how untrusted files reach her PDF tool's parsers, Amara does not want her bug-hunting agent working all of that out again from scratch.

The Claude Cookbook's vulnerability detection agent, built on the Claude Agent SDK for Python with `claude-opus-4-7`, passes earlier work forward. An earlier stage of its pipeline produces a threat model: a document listing entry points, trust boundaries and threats. The prompt for the find step, which searches for memory-safety bugs, embeds that text directly:

```python
FIND_PROMPT = f"""\
Find memory-safety bugs in the target source tree using the file tools
available to you.
## Threat model
Focus on the entry points and threats identified here; you do not need to
re-derive them.
{threat_model}
"""
```

The full prompt continues with reporting tiers and an output format. Amara can put her own write-up in `threat_model`, so the agent is told to concentrate on the entry points and threats she already identified.